A one-week pilot with five volunteers is how a furniture-design studio usually tries new settings. Its IT lead proposes the same for encrypting the studio's Claude Enterprise data under its own AWS KMS key, rolling back if people complain.

Customer-managed encryption keys (CMEK) can't be piloted that way inside the main organization. On Claude Enterprise, the key applies organization-wide, so adding it turns off or changes some features for every user, not only the volunteers. There is no rollback either: the key can't be removed or replaced, and Anthropic can't recover protected data if it's deleted.

Run the trial in a separate organization. An Owner or Primary Owner adds the key there under **Organization settings** > **Data and privacy** > **Encryption keys** in claude.ai, and the volunteers see which features differ.